A newsroom developer already has a web page laying out the fact-gathering agent he wants to build. His plan was to start the guided setup and retype the page's contents as answers, piece by piece.

The Claude Managed Agents onboarding command accepts a URL for this case. He places the address right after the subcommand:

```
/claude-api managed-agents-onboard https://...
```

When a URL follows the subcommand, the page it names replaces the onboarding interview. Run with no argument, `/claude-api managed-agents-onboard` would begin by asking him to describe what the agent should do and what kicks it off. Claude Managed Agents is the hosted service in which Anthropic runs the agent loop, and the developer supplies an agent config and an environment config. The URL form suits him because his starting material already exists as a page.